An identifier starting with `fdis_`, such as `fdis_01SDCCSbTxrXDpWc1phhtcfK`, is the tagged ID of a federation issuer in the Claude API, that is, an external OIDC identity provider that an organization trusts for workload identity federation. It appears in the `id` field next to `"type": "federation_issuer"`. Such an object comes back with status 200 once a request to the beta Create Federation Issuer endpoint, `POST /v1/organizations/federation_issuers`, succeeds.